# The Brand Guidelines Output Template: Purpose and Opening Sections

Brand Voice is a plugin that Tribe AI built for Claude Cowork, and its files are kept in Anthropic's knowledge-work-plugins repository on GitHub. Its guideline-generation skill includes `guideline-template.md`, titled the Brand Guidelines Output Template. The file is a raw markdown structure for a generated set of brand voice guidelines. Each part is filled from sources that have been discovered and analyzed, and any part with no data behind it is omitted instead of being left as an empty placeholder.

Guidelines built on the template begin with a record of how they were produced, called Generation Metadata:

```markdown
## Generation Metadata
- Created: [date]
- Version: [N] (incremented from previous if updating)
- Replaces: [previous version date, if applicable]
- Sources: [list of documents and/or conversations analyzed]
- Documents processed: [N]
- Conversations analyzed: [N]
- Discovery report used: [Yes/No]
- Overall confidence: [High/Medium/Low]
```

From this block a reader can tell when the guidelines were created, which earlier version they replace, how much material was analyzed and how confident the result is overall.

An Executive Summary of 2-3 paragraphs comes next. It answers three questions: what makes this brand distinctive, what the core personality is, and how content should feel to the reader.

Personality returns later in a more structured form. Under the heading Brand Personality, the template asks for an archetype, a brief sketch labeled "If our brand were a person," and a list of the core values expressed in voice. The archetype it offers as an example is "The Expert Friend," described as technically deep but never condescending.